**Localizing web search results for a Managed Agents agent**

*My agent answers questions about things to do around San Francisco. Can I tell its web search where the user is, maybe with a precise location?*

You can give an approximate location only. The web_search tool config in Claude Managed Agents has a `user_location` object for localizing search results, and `"approximate"` is the single supported `type`:

```json
{
  "name": "web_search",
  "user_location": {
    "type": "approximate",
    "city": "San Francisco",
    "region": "California",
    "country": "US",
    "timezone": "America/Los_Angeles"
  }
}
```

The other four fields are optional. `city`, `region` and `timezone` (an IANA identifier) each take 1 to 255 characters, while `country` is an uppercase two-letter ISO 3166-1 code. Add the entry to the `configs` array of `agent_toolset_20260401` in `POST /v1/agents`, with the beta header `managed-agents-2026-04-01`.